**Q: My teammate built the agent and is offline. Can I use my own login to pause it on our self-hosted Claude Managed Agents server?**

Your own single sign-on token works only if you are an administrator. A pause request needs the token of an administrator or of the person who created the agent.

The other credential is the server API key. You can send it in place of a token when the server has no single sign-on, or when you can't get a suitable token. Don't assume that it will be accepted, though, because the server's single sign-on settings can refuse the key. If you do pause with the key, it counts as an administrator, and with the built-in roles only an administrator can lift that pause.